After creating an event planning agent with `multiagent={"type": "multiagent_20261001"}` and nothing else in the block, a developer wonders what was just switched on and how many helpers can be attached.

In Claude Managed Agents (beta), this type has three settings, and each one is enabled or disabled independently:

- `workflows` turns on dynamic workflows, background programs that run many agents. It is enabled by default, and `workflows.predefined_agents` lists up to 20 agents.
- `subagents` turns on delegation, both to listed agents and to agents that the agent defines itself. It is also enabled by default, with up to 20 agents in `subagents.predefined_agents`.
- `advisor` gives the agent an advisor model to consult for guidance. It is disabled by default, lists no agents and takes a `model`.

The event planner can therefore run workflows and delegate, but it has no advisor yet. Amazon Bedrock offers neither this type nor advisor models.